The front-desk assistant at a hair salon can add appointments but has no answer to "what's on for Friday?". Its developer is considering a separate program just for reading the calendar.

A Claude API agent gains a capability through one more entry in the `tools` array, the list of tool definitions sent with each request. An entry has a `name`, a `description` and an `input_schema`, a JSON Schema object describing the arguments. This one lists a day's events, in Python:

```python
tools.append({
    "name": "list_calendar_events",
    "description": "List all calendar events on a given date.",
    "input_schema": {
        "type": "object",
        "properties": {"date": {"type": "string", "format": "date"}},
        "required": ["date"],
    },
})
```

`date` is the only argument, and it is required. Requests to `claude-opus-5-6` pass `tools=tools` as before. The salon's code also has to run the new tool, and it should process every `tool_use` block in a response, because there might be several.